High-resolution image input on Claude Opus 4.7 raises the maximum image resolution from 1,568 to 2,576 pixels on the long edge. It improves performance on computer use, screenshot understanding, and document analysis. Support is automatic and requires no beta header. Images might use up to approximately 3x more image tokens than on prior models.